Did the customer ask for a demo, and at which address can they be reached? Python code can get both answers from `claude-opus-5-6` as typed fields by declaring them on a Pydantic class, sending the class with the message and printing `response.parsed_output`. The recommended call in Anthropic's Python SDK for this feature, JSON outputs, is `client.messages.parse()`.

```python
from pydantic import BaseModel
# ...


class ContactInfo(BaseModel):
    email: str
    demo_requested: bool


client = Anthropic()

response = client.messages.parse(
    model="claude-opus-5-6",
    max_tokens=1024,
    messages=[
        {
            "role": "user",
            "content": "Extract the details: john@example.com wants to schedule a demo.",
        }
    ],
    output_format=ContactInfo,
)

print(response.parsed_output)
```